A museum already has a collections database, an internal API for loans and a file share of condition reports. Curators would like to ask, in ordinary language, "which of our ceramics are out on loan?" instead of learning three interfaces.

Tool use on the Claude API is the bridge between natural-language requests and the existing systems that fulfill them, including databases, internal APIs and filesystems. The developer describes each operation as a user-defined tool with a schema: search the collection, list loans, read a report.

Claude determines when and how to call them, based on the conversation. A call arrives as a `tool_use` block with JSON arguments. The museum's code runs it against the real system and returns a `tool_result` block, repeating while `stop_reason` is `"tool_use"`. Claude receives only the schemas and the returned results, never the implementation behind them.